**What do I give up by letting Claude call tools from a script?**

*Every optimization has a catch. What is it for programmatic tool calling on the Claude API?*

The catch is a small fixed overhead. Programmatic tool calling has Claude write code that calls your tools inside a code execution container (tool version `code_execution_20260120` or later). The container has to start up, and Claude has to generate the script. In exchange, you can save a lot in two places: tokens spent on tool results, and round trips through the model.

Which side wins depends on the shape of your workload. A job with many calls or bulky results has plenty of savings to cover the overhead. A job with a couple of tiny calls may have too little, so the overhead can exceed what you save.